The Claude Console replaces the Admin API as the place to create an Enterprise Frontier Safeguards (EFS) workspace in two situations. The first is when you need approval of a user profile for your whole application, which the Console can request. The second is when an Admin API request to create the workspace returns the following:

```text
baa_confirmation_required
```